**Q: Writing a design doc on refusal handling for Claude. How many retry approaches are there, and how do I rank them?**

There are three ways to retry a request that Claude refused. Server-side fallback, where the API does the retry, is the first choice wherever it's available to you, because it takes one request instead of two. Client-side fallback, a beta feature on the Messages API, is SDK middleware that resends the refused request to the next model in a list you supply; it covers SDK users whose model or platform has no API-side retry. The third is a retry you write yourself using fallback credit, which is the route for an app that calls the API over HTTP or needs custom logic. With the middleware, the credit is redeemed for you, so a cached conversation isn't billed as a second cache write.